**Design note: tools for a travel-briefing agent in Claude Managed Agents**

This agent prepares short briefings for travelers. It needs the open web and a weather lookup that the team's application owns. Claude Managed Agents (beta, header `managed-agents-2026-04-01`) accepts both kinds of tool in one `tools` list. With the Python SDK, where `client` is the SDK client:

```python
agent = client.beta.agents.create(
    name="Travel Briefing Agent",
    model="claude-opus-5-6",
    tools=[
        {
            "type": "agent_toolset_20260401",
            "default_config": {"enabled": False},
            "configs": [
                {"name": "web_search", "enabled": True},
                {"name": "web_fetch", "enabled": True},
            ],
        },
        {
            "type": "custom",
            "name": "get_weather",
            "description": "Get current weather for a location",
            "input_schema": {
                "type": "object",
                "properties": {
                    "location": {"type": "string", "description": "City name"},
                },
                "required": ["location"],
            },
        },
    ],
)
```

*Config entries without `type`.* Each `configs` entry has an optional `type` field, which the server works out from `name` when it is missing. Entries that set nothing beyond `name`, `enabled` and `permission_policy` are valid either way. Code that reads the response will see `type` on every entry.

*Room to narrow the web tools.* The `web_search` and `web_fetch` entries can take more settings: domain lists that decide which sites are reachable, a cap on fetched content, and a search location that localizes results. Amazon Bedrock does not offer these two tools.

*The custom tool.* It is declared with `"type": "custom"`, a `name`, a `description` and an `input_schema`.

*The rejected name.* Calling the weather tool `web_fetch` or `read` would fail with a 400 error, because a new custom tool can't reuse a built-in tool's name. The prefixes `mcp__` and `ant__` are also forbidden for new names.